**Launching a multi-agent orchestration from Python**

A Python program can start a Claude Code dynamic workflow, a script that coordinates many subagents, and follow it from launch through progress events to completion. With the Claude Agent SDK, the prompt asks for a workflow (for example, "Use a workflow to fact-check the draft investor update"), and `query()` streams the run. The options must also permit the tool named `Workflow`:

```python
allowed_tools=["Read", "Write", "Edit", "Glob", "Grep", "Workflow"]
```

This list is passed to `ClaudeAgentOptions`.